**What a Claude Platform documentation address does and does not reveal**

Current documentation for Claude Platform lives on platform.claude.com, and the English pages share the prefix `https://platform.claude.com/docs/en/`. The end of an address carries information too: a docs URL with the `.md` ending returns its page as Markdown.

The part between prefix and ending is a less complete guide, because a page can cover more than its path names. Three model pages show this.

The path `models/fable-5-2/whats-new-fable-5-2.md` leads to "What's New in Claude Fable 5.2". Only Fable appears in the path, yet the capabilities, API changes and availability described there are for Claude Mythos 5.2 as well as Claude Fable 5.2. A second page, "Prompting Claude Fable 5.2", serves both models in the same way and holds the prompting advice.

The path `about-claude/models/introducing-claude-fable-5.md` follows the same pattern for a different pair. "Introducing Claude Fable 5" describes Claude Fable 5 and Claude Mythos 5 together, with capabilities, API changes and availability stages for each.

The path `about-claude/models/migration-guide.md` names no model at all. This Migration Guide page works as a list: migration guidance is written per model, and the page enumerates those guides. A reader takes two steps, first opening the list and then opening the guide for the target model, meaning the model that the application is moving to.

A full address is the prefix joined to the path:

```bash
curl https://platform.claude.com/docs/en/about-claude/models/introducing-claude-fable-5.md
```

That command prints the page on Claude Fable 5 and Claude Mythos 5 as Markdown.